A developer at an event-planning agency builds an interactive seating chart with Claude and tries to send an outside caterer a public link. The option doesn't work. She also can't flag a poor answer, and the admin can't enable checks on newly installed add-ons.

All three limits follow from the agency's customer-managed encryption key (CMEK) on Claude Enterprise. Artifacts, such as her chart, can be shared with people inside the organization, while public sharing is unavailable. Response ratings are off, so members have no thumbs up or thumbs down. Skill and plugin security scanning is off as well: the setting can't be enabled, and skills and plugins get installed unscanned.

She can share the chart with colleagues and reach the caterer some other way. Since no scan takes place, the admin should not count on one when deciding which skills and plugins to install.